**Q: I ran the socket test to example.com from an agent pod in the Claude Agent SDK Kubernetes hosting cookbook and got "Network is unreachable". That error is the good outcome, right?**

Yes. A connection from an agent pod to `example.com:443` is supposed to fail with `OSError: [Errno 101] Network is unreachable`, or a timeout, and a non-zero exit. Calico, the networking plugin that `kind-quickstart.sh` installs, drops the route to anything except the egress proxy. The positive control, which shows that the path through the egress proxy is open, is the earlier request to the gateway returning model output:

```bash
curl -N -X POST http://localhost:8080/sessions/demo/messages \
  -H "Authorization: Bearer $ALICE_TOKEN" \
  -H 'Content-Type: application/json' \
  -d '{"prompt": "What tools do you have?"}'
```